**The sandboxed command and the `--control-fd` descriptor**

The descriptor given to `--control-fd`, over which the Anthropic Sandbox Runtime (`srt`) receives config updates, is not handed to the sandboxed command. On macOS and Linux, srt points that slot at `/dev/null` for the command, so nothing inside the sandbox can read the updates or write a config of its own. On Windows the command is spawned with the three standard streams alone, and the control descriptor is not among them.